`metric="dotproduct"` is the argument of Pinecone's `create_index` that selects the index's metric in the Claude Cookbook tutorial "Claude RAG agents with LangChain v1", published March 14, 2024 (Python, pinecone-client 3.1.0). The metric must be compatible with the embedding model that produces the stored vectors. For Voyage AI's `voyage-2`, either cosine or dotproduct qualifies, and the tutorial takes dotproduct.

```python
pc.create_index(
    index_name,
    dimension=len(vec[0]),  # dimensionality of voyage model
    metric="dotproduct",
    spec=spec,
)
```

In this call, `pc` is the Pinecone client, `vec` a sample embedding result and `spec` the cloud and region specification.